**Non-driving parameters**

A non-driving parameter is a dimension in a CAD model that looks like a parameter but does not control geometry. The design-space-explore skill in Anthropic's Claude for Manufacturing plugin gives two cases. A hole pattern might be positioned by a sketch constraint that ignores the "hole_spacing" parameter the engineer believes controls it. A fillet radius might be hard-coded on one feature and parametric on another with the same name. Such a model appears parametric in the tree without being so, and the failure stays hidden until variant generation is already running.